**General rules and their Google Cloud overrides**

Resumable Messages (beta, header `resumption-2026-10-08`) lets a client continue a stopped turn by returning a resumption token. Several of its general rules are narrowed on Google Cloud, and each narrowing belongs to one of the two offerings.

| Topic | General rule | Override |
|---|---|---|
| Server timeout | 60 minutes by default; `server_timeout_minutes` takes an integer from 15 to 60 with the beta header | Anthropic managed: use 15 to 29 |
| Output limit | A resuming request can change `max_tokens` | Google managed, with prompt caching and the Python, Go, Java, or PHP SDK: keep it fixed for the turn |
| Token scope | The organization and workspace that received the token | Google managed: the Google Cloud project |
| Message threads | `thread` can change on a resuming request | Google managed: threads aren't offered |

*Timeout.* The server timeout is the time the API spends on one request. On Claude Models on Google Cloud (Anthropic managed), a request can end once 30 minutes have passed, half of the default, and it then carries no token. A timeout below 30 lets the turn pause before that happens.

*Output limit.* On Claude Models on Google Cloud (Google managed), holding the limit constant is what users of those four SDKs do in place of ordering request fields. In code, that means one value of `max_tokens` (Python), `MaxTokens` (Go), `.maxTokens()` (Java), or `maxTokens` (PHP) from the first request of the turn to the last. The condition applies when prompt caching is used.

*Scope.* Because the project replaces both the organization and the workspace, a token issued to one Google Cloud project is unusable in another.

*Threads.* Their absence on the Google-managed offering is independent of resumption. A request can't use message threads there with Resumable Messages enabled or without it.